`web_search_tool_result` is an example of a server tool's result block in the Claude Messages API. Its `tool_use_id` field carries the `id` of the call that produced it, which ties the result to the call. Sometimes a server tool is deferred because Claude requested it in parallel with a client tool that your code runs. If Claude called that server tool directly, its result block appears first in the `content` of the next response, the one returned after you send your `tool_result` message.